**One reported cause can hide other failed checks**

A removed thinking block may have failed several of the beta Messages API's binding checks, yet its report names only the highest-ranked failure. The organization check (`organization_binding_mismatch`) outranks the end-user check (`end_user_binding_mismatch`), which outranks the model check (`model_binding_mismatch`), and the preceding-conversation check (`prefix_binding_mismatch`) ranks last. Seeing an organization mismatch thus does not show that the other three checks passed. The value is found in the `reason` field of the `thinking_dropped` entry in `input_transformations`, returned with the `thinking-binding-controls-2026-08-01` beta header.